After upgrading his fintech team's review workflow, Callum notices that the comment which used to show Claude's progress on each pull request no longer appears. A teammate asks whether something broke.

Nothing broke. In Claude Code Action v1.0, automation mode, meaning a workflow that has the `prompt` input, doesn't create tracking comments by default, in order to reduce noise. To get them back, Callum sets the new input `track_progress: true`. It forces tag mode with tracking comments and creates progress indicators just like v0.x agent mode did:

```yaml
- uses: anthropics/claude-code-action@v1
  with:
    track_progress: true # Forces tag mode with tracking comments
    prompt: |
      REPO: ${{ github.repository }}
      PR NUMBER: ${{ github.event.pull_request.number }}

      Review this PR for security issues
    anthropic_api_key: ${{ secrets.ANTHROPIC_API_KEY }}
```

The input works only with certain pull request and issue events, and an unsupported event causes an error.